**Defining a type for Claude project tags errors. Can I mark `details` as required?**

Make it optional. The Admin API for project tags (beta) returns errors in the standard error shape, and many `400` and `403` errors add a code in `error.details.error_code` that says what went wrong:

```json
{
  "type": "error",
  "error": {
    "type": "invalid_request_error",
    "message": "tags: every key must name a tag key defined in claude.ai's settings",
    "details": {
      "error_code": "unknown_tag_key"
    }
  },
  "request_id": "req_018EeWyXxfu5pfWkrYcMdjWG"
}
```

Most other errors have no `details` object, and that includes `404` errors. Some `400` and `403` errors arrive without a code too, such as a `400` for a malformed body or a `403` for an Admin API key that lacks a scope. Check that `details` exists before you read `error_code`.